**Q: Our gateway sits in front of Vertex and handles auth. Can background sessions use it?**

Yes, conditionally. Claude Code forwards a cloud-provider gateway to a background session (agent view, research preview) when the dispatching shell selects the provider and exports the gateway endpoint with its auth-bypass flag:

```bash
export CLAUDE_CODE_USE_VERTEX=1
export ANTHROPIC_VERTEX_BASE_URL=https://gateway.example.com
export CLAUDE_CODE_SKIP_VERTEX_AUTH=1
```

The endpoint and flag travel with `ANTHROPIC_CUSTOM_HEADERS`, under the conditions for a shell-exported `ANTHROPIC_BASE_URL`. The supervisor, which stops and restarts session processes, must have been started from a shell exporting the same gateway. You must also be backgrounding your own session with `←` or `/background`, or dispatching, waking (by attaching or replying), or restarting with `claude respawn` a session in your current directory. Forwarded values affect only the running process and are never written to disk.